A freelance developer named Tomás has a new contract to add Zoom meetings to a tutoring company's desktop app. His first question is where to read about starting up the SDK and authenticating.

The answer is in the module map for the Electron Meeting SDK, part of the partner-built Zoom plugin for Claude in the anthropics/knowledge-work-plugins repository on GitHub. The map's first group, "Bootstrap and auth", covers three modules: `zoom_electron_sdk`, `zoom_auth` and `zoom_meeting`. Each one appears as a file named in the pattern `module-<name>.md`:

```
module-zoom_electron_sdk.md
module-zoom_auth.md
module-zoom_meeting.md
```

Tomás should note that `zoom_meeting` itself belongs to this group. The modules with longer names such as `zoom_meeting_audio` and `zoom_meeting_video` are listed separately, under "Core meeting controls".